The API key does not belong on the desktop that a model controls, and neither do the model loop or the toolset itself. Those run outside, while the desktop lives in a container or VM dedicated to a single session, free of credentials and host mounts, and able to reach just the hosts required by the task. Screen content can try to provoke harmful actions, which is the reason for this arrangement. It is how you isolate a desktop driven by `BetaAbstractComputerToolset20260801`, the beta computer toolset class in the Anthropic TypeScript SDK.